# Credential helpers in Claude Desktop on 3P

Claude Desktop on 3P needs a credential to call the inference provider it is configured for. One way to supply it is a *credential helper*, an executable that you provide on the user's machine and that prints a short-lived inference token to standard output (stdout). The app launches the helper whenever it needs a credential, keeps the result in a cache for a configurable time, and launches the helper again when the credential expires.

Helpers exist for token sources that the built-in interactive sign-in options don't reach. An internal secret broker, a command-line tool, or an SSO flow outside those options are the typical cases.

Setup has two parts. First, install the executable on every device, in a folder that only administrators can change. Second, set the `inferenceCredentialHelper` key to the executable's full path:

```json
{
  "inferenceCredentialHelper": "/opt/corp/bin/corp-cred-helper"
}
```

The contract between the app and the helper is narrow. The process has to finish with exit code `0`. Its stdout has to hold exactly one of two things: a single bare token, or a JSON object. With a bare token, Claude Desktop trims stdout and uses all of what remains as the bearer token, which is why banners, prompts and log lines are not allowed there. Output on stderr is logged for diagnostics and has no other effect.

The scope is narrow as well. `inferenceCredentialHelper` authenticates the inference connection and nothing else. An MCP server deployed through the `managedMcpServers` key gets its credentials from a different setting, `headersHelper`, which is configured per server.